**Q: Python MCP client, resource URI is a plain `str`. Pass it straight to the session?**

Wrap it first. In the Python client pattern from the Claude Academy course "Introduction to Model Context Protocol", the URI string goes inside pydantic's `AnyUrl` type before it is handed to the session's `read_resource` method:

```python
from pydantic import AnyUrl

async def read_resource(self, uri: str) -> Any:
    result = await self.session().read_resource(AnyUrl(uri))
```

Your own function can accept `uri` as a `str`, as shown, and convert it at the point of the call. The call is awaited, so it sits inside an `async` function. The `result` is the Model Context Protocol (MCP) server's response, and it carries a `contents` list with the resource content.